**Marked-up internal chargeback rates in Claude Code**

An organization that charges Claude usage back to its own teams at a marked-up rate got support for that in Claude Code 2.1.271 on September 14, 2026. The markup could go as high as a factor of 10 and no higher. Administrators expressed it as a `multiplier` value above 1, set either in the `modelPricing` managed setting or in the Claude apps gateway's `pricing` block.